**Reading Versus Writing in the RainFocus Connector for Claude**

Claude can both retrieve and change event data through the RainFocus connector, which connects it to events run on the RainFocus platform. The connector's marketplace listing attaches a specific condition to changes: the organization's RainFocus admin enables write actions individually, tool by tool, so that Claude holds only the write access that a given use case needs.

| Area | Retrieving | Changing (admin-enabled) |
|---|---|---|
| Attendees | Look up by name, email, company, or custom attribute | None listed |
| Exhibitors and booths | Review records | Update records, including staff assignments |
| Meetings | Check availability for meeting programs | Create and manage meetings, add participants |
| Accounts | `get_account_load` is among the listed tools | Create and update accounts |
| Registration codes | None listed | Manage codes |

On the retrieval side, nine of the connector's tool names begin with `get_` and end in `_load`. Their names refer to accounts, attendees, attributes, attribute values, booths, exhibitors, meetings, rooms, and sessions:

```
get_account_load
get_attendee_load
get_attribute_load
get_attributevalue_load
get_booth_load
get_exhibitor_load
get_meeting_load
get_room_load
get_session_load
```

The difference shows up when one topic spans both columns. Asking Claude to review a booth record is retrieval, while asking it to change the staff assigned to that booth is a write action that the admin has to have enabled. Checking availability for a meeting program and creating a meeting divide in the same way. Because enablement happens per tool, turning on one write action is a separate decision from turning on another.